**Crop tool: purpose, evidence and recipe**

A crop tool gives Claude the ability to "zoom" in on the regions of an image that matter for a task. An agent skill can provide the same ability. The technique has proven effective for raising performance beyond the already improved vision of Claude Opus 4.5 and Claude Opus 4.6, and testing has shown consistent uplift on image evaluations when Claude can zoom. Anthropic publishes a recipe for building the tool at https://platform.claude.com/cookbook/multimodal-crop-tool.